**Pre-upgrade checklist: Claude Desktop changes that removed a prompt or a review**

Three release changes in Claude Desktop reduced how often a user confirms something. An administrator who deploys managed configuration can check each one before upgrading devices.

- [ ] **Auto mode on more models.** Auto is a permission mode for Code sessions. Release v20.24353.0 (2027-01-05) made new Code sessions on Claude Opus 4.6 and Sonnet 4.6 start in Auto mode too. Leaving `autoModeEnabled` unset doesn't prevent this; only `false` does.

- [ ] **Microsoft 365 write tools in Code.** Release v20.12914.0 (2026-12-31) stopped most write tools of built-in Microsoft 365 from asking in Code's Auto and Bypass permissions. Read this together with the first item: a new session on Claude Opus 4.6 or Sonnet 4.6 that starts in Auto mode falls under this rule. To keep the prompt, set `toolPolicy` to say `ask`.

- [ ] **Tools in chats and tasks.** The same `managedMcpServers` change covered the read tools of an `http` entry named Microsoft 365 or `m365`, and `slack_send_message_draft`. Search the entry names for variants as well, because forms with `-`, `_` or other capitals count. Here too, `ask` in `toolPolicy` keeps the prompt.

- [ ] **Imported project instructions.** With `automatic3pImport` on in `claudeAiImport`, v20.12914.0 began to use project instructions copied from the computer's earlier third-party sessions at once, without the user's review. Confirm whether `automatic3pImport` is on, and tell users that the review step is gone if it is.